On Monday, Jonas moved his sports statistics site's collector to a new hostname and left a 301 response at the old one, as he does for web pages. Claude spans stopped arriving right away.

The redirect caused it. When the Claude API delivers spans to a telemetry destination, the OpenTelemetry endpoint registered with the beta `POST /v1/organizations/telemetry_destinations`, it never follows redirects. One answer with a 3xx status disables the destination at once, and its `state` shows the cause:

```json
{"type": "disabled", "reason": {"type": "redirect"}}
```

This differs from `sustained_failure`, which requires failures that last longer than a threshold. Spans produced while the destination is disabled aren't delivered later, so the gap since Monday stays. Jonas needs the destination's `endpoint_url` to name an address that answers deliveries directly, without a 3xx status.